For programmatic tool calling, the Claude Platform feature in which Claude's code calls your tools, the zero data retention (ZDR) status is "not eligible." The reason lies in how the feature is built: it runs on code execution containers, and data is retained for up to 30 days. The feature itself is stable and uses the code execution tool at version `code_execution_20260120` or later.